Omar, a department head, belongs to both the all-staff directory group and the administrators group. The owner setting up **Group mappings** in Claude for Government wonders which mapping wins for him, and is considering mapping all-staff to **User** for tidiness.

Seat tiers and roles resolve overlaps differently. When a provisioned user belongs to several groups mapped to a seat tier (which sets models and usage limits), the group highest in the tenant's group priority decides. For roles, which control admin portal access, an order that admins can't see or change decides, and **User** can win over **Owner**.

The all-staff group should therefore not be mapped to User, and neither should any other group that includes Owners, because Omar could be demoted. The mapping isn't needed anyway: once a role mapping exists, directory-linked members in no mapped group get User, except a Primary Owner.